A senior banker reviews a junior colleague's letter to prospective buyers of a client's company. It rambles, and it never says what will make one offer beat another. She wants to explain why both flaws matter.

Two notes in the process-letter skill give the reasons. The skill is part of the Investment Banking plugin in Anthropic's anthropics/financial-services repository, and a process letter tells buyers how a sale will run and how to bid. The first note says, "Process letters set the tone for the entire deal — be clear, professional, and organized". The second tells Claude, "Always include the evaluation criteria — buyers want to know how they'll be judged". In the final bid or second round letter, the skill names those criteria as price, certainty, speed and fit.